Every result that comes back to a solar installer's quoting assistant gets matched on one field name, `tool_use_id`. The developer's own roof-measurement function never seems to finish, and it fires again after each reconnect.

Claude Managed Agents pairs each kind of tool call with its own closing event, and the ID field differs among the three. Anthropic's Python reference loop for custom tools (Python 3.11+, `anthropic` 2.19.0+, `beta.sessions` API) handles them separately:

```python
case "user.custom_tool_result":   # closes agent.custom_tool_use
    states[event.custom_tool_use_id] = "closed"
case "agent.tool_result":         # closes agent.tool_use
    states[event.tool_use_id] = "closed"
case "agent.mcp_tool_result":     # closes agent.mcp_tool_use
    states[event.mcp_tool_use_id] = "closed"
```

Custom tools are functions the client runs, `agent.tool_use` covers built-in tools, and `agent.mcp_tool_use` covers tools on MCP servers. The `states` dictionary maps call IDs to their state. Once a call is `"closed"`, the loop shows no approval prompt for it and does not execute it a second time.